**Q: I changed my Claude Code hook's matcher to `Bash|Monitor` but kept `"if": "Bash(tail *)"`. It runs for Monitor commands, yet `allow` still does nothing. Which combinations fail?**

Yours is one of them. When the matcher includes Monitor or is omitted but `if` names Bash, the hook gets the Monitor call's own input, while `allow` and `updatedInput` have no effect.

A `Bash` matcher without Monitor, which runs on Monitor shell commands for `PreToolUse` and `PermissionRequest` in v2.1.314 or later, has two more cases:

* With an `if` naming Bash, like `Bash(tail *)`, or no `if`, the hook gets a Bash call, and `allow` and `updatedInput` have no effect.
* With an `if` naming Monitor, the hook doesn't run.

Keep `Bash|Monitor` and change the condition to `Monitor(tail *)`, or remove `if`.